To put a user into a Zoom meeting embedded in a web page, an app has to supply four values: an SDK JWT obtained from its backend, its SDK Key (also called the Client ID), the number of the meeting, and the name to display. In Zoom's Component View (`ZoomMtgEmbedded`), these become the required `signature`, `sdkKey`, `meetingNumber` and `userName` parameters of `client.join()`. Only `meetingNumber` accepts either a string or a number; the other three are strings. The requirement is listed in the `zoom-meeting-sdk-web-component-view` skill, part of the partner-built Zoom plugin in the anthropics/knowledge-work-plugins repository.

```javascript
await client.join({ signature, sdkKey, meetingNumber, userName });
```